**Getting vulnerability finding and triage as a managed product**

Finding candidate vulnerabilities in a codebase and then triaging them (checking that each is real and scoring its severity) can be built by hand or used in hosted form. The hand-built route is a Python pipeline on the Claude Agent SDK, which a Claude Cookbook tutorial of April 22, 2026 walks through: threat model, find, triage, report. For the hosted route, that tutorial named Claude Code Security, the managed product with equivalent find-and-triage capability.